A security engineer's company already has an arrangement under which its Claude data is not retained, and she wonders what stands between a bad actor and harmful output in that setup. Anthropic says customers who rely on legacy zero data retention (ZDR) are protected by Claude's classifiers. These are real-time safeguards that screen individual requests to assess whether they might cause harm. Anthropic also states their limit: sophisticated attacks generally occur across multiple queries, and any single request might look harmless in isolation. To catch such attacks, Anthropic uses a second defensive layer, automated safety monitoring, which looks for patterns of misuse across many requests. Enterprise Frontier Safeguards (EFS) is how Anthropic provides that layer without storing any customer data.